**Worked example: governing a research summarizer skill**

A finance team in a Claude Enterprise organization asks for a research summarizer, built as a skill (a folder of instructions, scripts and resources that Claude loads when a task calls for it). Governing any customization comes down to three questions, and the admin takes them in order.

**What may it do when it runs?** Skills depend on capabilities such as running code, searching the web or reading files. The admin identifies which one the summarizer needs, because a skill runs only when its capability is on. Left off organization-wide, that capability would make the summarizer unavailable altogether. When enabling the capability, the admin checks it together with the skills that teams will rely on that need it.

**Who can create it, and who can use it?** The admin first looks for a skills toggle on the finance group and finds none. Whether members can create and use skills is set for the whole organization, above the level of groups. Finer control comes from custom roles. An analyst can build the summarizer if their custom role has the Create skills capability, and the role's sharing capabilities decide whether the analyst can share it.

**How does it move from its builder to everyone else?** Finance wants the summarizer visible only to its own group. Unlike the create-and-use setting, distribution can attach to a group. The skill is bundled into a plugin, a package that installs skills and other components together, and the plugin is assigned to the finance group. Only that group sees the skill.